Two bakers share a tablet in the back of a shop, and it is logged in to a wholesale-ordering app as the owner. The assistant adds the app's connector in Claude. The app's server ignores the existing session, and she signs in with her own Claude account.

Treating a logged-in person as logged out is allowed in connector sign-up, part of the beta service for signing in with Claude. When the person then signs in as someone else, your server decides which account to use. It logs the person in to that account and names it on the permission screen, the page where she allows Claude access, so she can see what connects.

One write is ruled out. The `sub`, the value that your server uses to look up an account after validating the ID token, must not be stored on the account that the browser was already logged in to, here the owner's.